Two founders have built an internal scheduling app with no browser-level tests at all. Neither knows where to begin or which flows deserve coverage first.

The starting point in the Kane CLI Agent Tests plugin, listed in the Claude marketplace, is the `scaffold-agent-tests` skill. It is meant to be used only when the user asks to set up, scaffold, plan or write agent tests, end-to-end tests or Kane tests for the app in the current repository. A matching request can be as short as the plugin's own example:

```
set up agent tests for this app
```

The skill begins by reading the repository. According to the plugin's listing, Claude then proposes what to test and writes only the tests the user approves, so the founders review the plan before any test is written.